When a scheduled run in Claude Managed Agents (beta) fails to start a session, the places to see it are the `deployment_run.failed` and `deployment.paused` webhooks. A team whose agents rely on MCP OAuth credentials has another failure to watch, namely a credential that can no longer refresh. Managed Agents surfaces that case through the `vault_credential.refresh_failed` webhook.